Claude Platform exposes rate limit information through the Rate Limits API, one of its organization management APIs. The API is made of report endpoints that cover two levels: the organization and its workspaces. Those endpoints accept filters, so a caller can narrow what a report returns. The endpoints and the available filters are described at `https://platform.claude.com/docs/en/manage-claude/rate-limits-api.md`.